Token totals on the weekly report of a subtitle-editing tool run slightly higher than expected. Its developer sums values from exported traces, and he tried removing repeats by matching timestamps, which also threw away real requests that happened at the same moment.

The repeats come from how the Claude API exports OpenTelemetry spans, the records it emits for each model request and each tool use that it runs. Delivery to a destination, the OTLP endpoint configured to receive them, is at least once. The same span can therefore arrive more than once.

The correct key for removing duplicates is the pair of trace ID and span ID. Two records that share both values are the same span, so he keeps one and discards the rest before summing. The trace ID alone isn't enough, since one trace can hold many different spans.